**Anthropic Python SDK 0.47.0**

Version 0.47.0 of the Anthropic Python SDK came out on 2025-02-24 with three listed features. On the API side, it added Claude 3.7 and support for thinking. On the client side, it added more status exceptions, and it allowed `NotGiven` to be passed for the request body.